**Why one level of a skill has no size figure**

A script can be executed without being read into the context window. On that basis, the skill-creator guide preserved in the plugin-dev plugin for Claude Code sets no word count for the part of a skill that Claude draws on as needed, and calls its size unlimited. That part is the skill's bundled resources (scripts, references and assets), which form the third of the three loading levels in progressive disclosure, after the metadata and the SKILL.md body.